**The two side-by-side results for a paid latency lever**

The two-result comparison applies whenever a latency lever that costs money (a lever being a change that can shorten the wait) has been measured on a Claude API workload. One result is the best configuration at no more than today's cost. The other is the best configuration within the cost limit. The first shows what the changes achieve with no money added, and the gap between the two is what the extra dollars buy.